Jamal, a records clerk, left Claude for Government open on a shared front-counter computer. He ended that login remotely, but a coworker later mentioned that clicking to sign in at the counter went straight into Jamal's account with no password.

Signing out another session from the **Sessions** tab in the Claude for Government web portal ends only that Claude session. It does not touch the agency's single sign-on session, which is the login held with the agency's identity provider. If someone at the other computer tries to sign back in, the identity provider may still let them through without re-entering a password. When that is a concern, as with a shared computer left signed in, two steps are needed in order. Jamal first signs the session out on the **Sessions** tab, then contacts his agency's identity team to end the single sign-on session.